Sign-off from both IR (investor relations) and the CCO (chief compliance officer) is required for limited partner (LP) reports, and it has to happen outside the agent that stages them. Anthropic lists this under "Not guaranteed" for one of the managed-agent templates in its anthropics/financial-services repository: Valuation Reviewer, whose `publisher` tier produces `./out/lp-pack-<fund>.xlsx`.